The QuickBooks report traps file, part of Anthropic's Small Business plugin, is built around one theme. A QuickBooks tool often offers a convenience answer, such as a `summary` object or a readiness flag, and that answer is not trustworthy when the rows of data say otherwise. The instruction the file gives to skills is short: "Total the rows yourself, and believe the call that returned rows."